**Seeing `web_search` in a roster agent's tool list proves it can search once the coordinator spawns it, yes? (Claude Managed Agents)**

It doesn't. In a Claude Managed Agents multiagent session (beta), a roster agent, meaning one the coordinator can delegate to, is bound by the coordinator's `allowed_domains` as well as its own, and the allow-lists intersect. Suppose the coordinator allows only `vendor-a.example` and the roster agent allows only `vendor-b.example`. The lists are disjoint, so no domain survives. The tool stays present on the agent, but every `web_search` or `web_fetch` call fails with `url_not_allowed`. To check your setup, compare the two allow-lists and keep the roster agent's list inside the coordinator's.